A volunteer who chairs a neighborhood garden committee needs to get five busy people into one planning session, and she wants to arrive knowing who will attend. She is unsure whether linking her calendar to Claude suits a job like that.

The Google Calendar listing in the Claude marketplace names five situations in which it describes the connection as useful. Three match her case directly: scheduling new meetings by finding mutual availability, coordinating schedules across multiple people, and preparing for meetings by reviewing attendee lists and details. The other two are understanding what's coming up and managing a calendar by creating or updating events. By that description, she could ask Claude to find a time that suits the members, create the event, and later go over its attendee list with her.